**Task fields in `TaskCreated` and `TaskCompleted` input**

`task_id` and `task_subject` arrive in the JSON input of Claude Code's `TaskCreated` and `TaskCompleted` hooks, alongside the common input fields. `task_id` is the task's identifier and `task_subject` is its title. Two further fields are optional and may be absent: `task_description`, the detailed description, and `teammate_name`, the teammate creating or completing the task. The task-specific part of the input looks like this:

```json
{
  "task_id": "1",
  "task_subject": "Implement user authentication",
  "task_description": "Add login and signup endpoints",
  "teammate_name": "implementer"
}
```